On Monday morning, Devendra returns from two weeks of leave. He wants to know what he should pick up next on his team's board, what the goals are, and whether he can log a new item he noticed while away, all without leaving Claude.

His team uses the no-cows board, and the No Cows plugin in the Claude plugin marketplace is built for it. According to its listing, No Cows covers what is next, cards, goals, the Story, Jev's lessons and filing items, along with board management. For Devendra, "what is next" and goals match his first two questions, and filing items matches his third. The plugin reaches the board through the no-cows MCP connector.